**I finished Claude 101 and keep seeing "Cowork" mentioned. What is it, and is there training for it? My developer friend also wants something for coding, preferably without paying.**

Claude Cowork is Claude's desktop companion for multi-step work. The course that teaches how to use it is "Introduction to Claude Cowork," and it is free.

Your friend should take "Claude Code in Action," which covers using Claude for development workflows. That course is free as well, so neither of you has to pay for the training. The choice comes down to the work: multi-step tasks on the desktop point to the Claude Cowork course, and development workflows point to the Claude Code course.